`updated_at` is a read-only String on each item of the `anthropic_beta_memory_stores` data source in the Anthropic Terraform provider. It records, in RFC 3339, when the memory store was last changed. Changing the store's `name`, `description` or `metadata` updates it, and archiving the store does too. Changes to the store's memories don't.

```hcl
data "anthropic_beta_memory_stores" "all" {}

output "last_changed" {
  value = data.anthropic_beta_memory_stores.all.items[*].updated_at
}
```